# Review comments on a proposal: an AWS agent that takes new instructions mid-session

The proposal describes a research agent hosted on AWS. Operators must be able to add a system-level instruction while a conversation is running. The feature for this is the mid-conversation system message: in the Messages API it is a `{"role": "system"}` entry appended to `messages`, and in Managed Agents it is a `system.message` event that applies to that turn and all later turns.

**Draft:** "We will run Managed Agents on Amazon Bedrock (bedrock-runtime)."

**Comment:** For this feature, bedrock-runtime lists the Messages API and nothing else. The AWS option that lists Managed Agents is Claude Platform on AWS, where the Messages API is available as well. Change the platform or drop Managed Agents.

**Draft:** "As a fallback, our Converse client on bedrock-runtime will send the system entry in `messages`."

**Comment:** That fallback needs a different call. On bedrock-runtime the feature is offered through InvokeModel only, and Converse is excluded.

**Draft:** "Model: Claude Mythos 5.2."

**Comment:** After the move to Claude Platform on AWS, this choice has no support listed. No Claude Mythos model appears there for either API. Microsoft Foundry (hosted on Azure) has the same gap, so it is no way around the problem.

**Draft:** "Alternatives to be decided."

**Comment:** Pick from the ten models that Claude Platform on AWS lists, identically for Managed Agents and the Messages API:

| Family | Versions |
| --- | --- |
| Claude Fable | 5.2, 5.1, 5 |
| Claude Opus | 5.6, 5.5, 5, 4.8 |
| Claude Sonnet | 5.6, 5.5 |
| Claude Haiku | 5.5 |

**Requested change:** Managed Agents on Claude Platform on AWS with a model from the table. If Claude Mythos 5.2 is fixed, use the Messages API through InvokeModel on bedrock-runtime, which lists it.